Posting a value that a project tag key's list already holds does not alter it in the Claude API's beta organization endpoints. The existing value comes back as it was, and one that had been archived remains archived, which is why `archived_at` in the response needs to be inspected. This behavior belongs to the operation that puts values on a tag key's list, Add Project Tag Value:

```
POST /v1/organizations/apps/project_tag_keys/{project_tag_key_id}/values
```